A `user` message that delivers late results is tool output, not consent. In async tools on the Claude Messages API, a late result is a `tool_result` block for an earlier call that was first answered with `status: "running"`. After Claude's `end_turn`, the application sends those blocks in a message with the `user` role, in the spot where a person's reply would otherwise appear. The role and the position don't make it an approval: the application must not count that message as the user agreeing to a risky call.